Tools that execute on hosts you configure, log, and audit fall under your organization's own compliance and audit controls. The same placement lets them call internal services lacking a public route and work on data that has to remain inside your network. For any of these needs, Claude Managed Agents (beta) offers the self-hosted sandbox. Keep its boundary in mind: files and processes remain on your machines, but tool output returned to the model travels to the Anthropic-operated Managed Agents service regardless.